Git for Windows 2.54 is the minimum version to have before you run `git worktree remove` on a Claude Code worktree that contains an NTFS junction, a link that points to another folder. Older versions of Git for Windows can also delete the files in the folder the junction points to. On Windows, update first, then remove the worktree, the separate working directory a Claude Code session ran in:

```bash
git worktree remove <path>
```